Every museum using an audio-guide script generator appears as **Linked**, yet since the developer changed one authentication setting, requests sent with the app's service account alone come back as 403 `user_profile_not_billable`.

The setting was operator-only authentication, part of linked billing, the Claude Platform OAuth beta feature for charging Claude API usage to a customer's organization. With it turned off, only a customer's own access token can bill that customer, whatever the **Linked** label says.

The fix depends on what the developer holds for each museum:

- **The museum's access token:** send the request with it. If it has expired, refresh the OAuth tokens first.
- **No refresh token, or a refresh that returns `invalid_grant`:** link the museum again.

This is the one cause of `user_profile_not_billable` that linking the same organization again can fix.